**Q: We run a Claude API agent on Opus and need to cut spend. My teammate says Opus at low effort must be the cheapest way to keep quality. Would Sonnet at high effort actually come in lower?**

It did, by a wide margin, in the Claude Cookbook notebook "Cost Optimization on the Claude API" (August 9, 2026). That notebook tested an insurance-claims agent on 10 eval claims with prompt caching on. Sonnet at high effort passed 10/10 in both trials, at $526 and $548 per 10,000 tasks. Opus at low effort also passed 10/10 twice, at $1,206 and $1,205.

For the same score, Sonnet at high effort cost less than half as much. The comparison covers one workload in one saved run, and agent loops are nondeterministic, so test both configurations on your own tasks.